**Where the proxy URL goes on Deno and on Bun**

The place to write a proxy address differs between Deno and Bun when you use the Anthropic TypeScript SDK. In a Deno program, the address is an argument to `Deno.createHttpClient`, and the object that comes back is what the SDK receives:

```typescript
import Anthropic from "npm:@anthropic-ai/sdk";

const httpClient = Deno.createHttpClient({ proxy: { url: "http://localhost:8888" } });
const client = new Anthropic({ fetchOptions: { client: httpClient } });
```

Bun skips the intermediate object, so `new Anthropic({ fetchOptions: { proxy: "http://localhost:8888" } })` is enough. The keys to remember are `fetchOptions.client` for Deno and `fetchOptions.proxy` for Bun.